Some functionality in Anthropic's TypeScript SDK does not belong to any one API resource. A developer browsing the `anthropics/anthropic-sdk-typescript` repository for the public modules that implement this kind of resource-independent behavior will find them in the directory named `core`, located under `src`. Its path from the repository root is `src/core`.